Three optional inputs control how skills are listed through the Anthropic Terraform provider, which is a public beta: a list of strings for extra beta header values, a number that caps how many items are fetched, and a string that filters by origin. They are named `betas`, `max_items` and `source`, and they make up the full argument set of the `anthropic_beta_skills` data source. Since every one is optional, an empty block is valid.

```hcl
data "anthropic_beta_skills" "no_arguments" {}
```